Kenji opens the settings of a sailing school's decrypting outbound gateway and finds two defaults: rewrite or drop custom headers, and log every header in full. He is about to route Claude's connection to the lesson-booking tools through it.

Both defaults conflict with what an MCP tunnel in Claude Enterprise needs from a forward proxy that intercepts TLS. Two header rules hold whichever inspection choice is made. The proxy passes `anthropic-beta` unchanged in the setup component's requests to `api.anthropic.com`, and it keeps the `Authorization` header out of its logs.

A further rule applies only if the proxy inspects all connections instead of exempting the tunnel client. For `elm.relay.anthropic.com` and `maple.relay.anthropic.com`, it must pass the `Authorization` and `X-Relay-*` headers unchanged. Under full inspection, Kenji's gateway forwards `Authorization` intact to those hostnames and still never logs it.